**Worked Example: A Zoom Cobrowse Agent Sees Error `30308`**

Suppose that a developer's Zoom Cobrowse integration lets the customer start a session, but the agent's join attempt returns `Pincode is not found` / error `30308`. The Cobrowse 5-Minute Preflight Runbook in the partner-built Zoom plugin (anthropics/knowledge-work-plugins) offers a way to reason about this.

*Read the symptom.* The runbook's fast decision tree maps "Agent cannot find PIN" to two candidate causes: a wrong PIN source or a wrong session order. Had the failure been an invalid token, the tree would point to the JWT claim names and the signing secret instead.

*Test the PIN source.* Error `30308` is a common symptom of taking the PIN from the wrong place. The only user-facing PIN should be the one from the customer SDK event `pincode_updated`, and the agent has to join with that same value. If the page displays a provisional or debug PIN from a backend record, that display should be removed.

*Test the order.* The recommended sequence has the customer get a customer JWT and start the session, then has the PIN generated on the customer side, and then has the agent get an agent JWT and join. An agent flow that begins before the customer session is active often fails to join.

*Confirm the fix.* The developer runs the runbook's three quick checks. The backend config endpoint should return the expected credential flags. The customer page should show a single Support PIN that comes from the SDK event. The agent page's join should use the same Support PIN and return an actionable response, not a generic 404.